A brand protection manager at a shoe company finds the company's product photos copied onto a site whose host appears to operate outside the United States. She wants to send the usual American copyright complaint and have the pictures pulled.

The takedown skill (`/ip-legal:takedown`) in the ip-legal plugin of Anthropic's claude-for-legal repository tells Claude to raise the location problem before drafting. The skill treats DMCA §512, the notice-and-takedown system, as US federal law that runs against service providers subject to US jurisdiction. When the service provider, the content or the infringer sits outside US jurisdiction, Claude is told to flag it. A US DMCA notice may be the wrong instrument in that case, or it may need to be paired with a notice under a local regime. She would start with:

```
/ip-legal:takedown --send
```